A developer at a sports ticketing company is building an internal assistant whose only job is to look at data held in Informatica's IDMC. Each request is already known to be an exploration request, so he sees little point in sending it through a step that works out and runs a whole plan. He asks whether the assistant can go straight to the exploring.

It can, using the Informatica Data Exploration MCP server from the Claude marketplace. According to its listing, this server sits one layer below the planner MCP, the MCP (Model Context Protocol) server used to run a whole plan. Because of that position, callers who already know that they want to explore data can invoke discovery directly. His assistant fits that condition, so he connects it to Informatica Data Exploration, which wraps Informatica's CLAIRE data-exploration agent, and has it call that server's tools directly.